"Before / After" is a table in the portfolio-rebalance-review drift-analysis template of Anthropic's Claude for Financial Advisors plugin. It is placed directly after the draft rebalance plan, appears only on a full rebalance prep, and has four columns:

```
| Asset Class | Target % | Current % | After Draft Plan % |
|---|---|---|---|
| | | | |
```